**Adding web access to a shell-based agent**

An agent on the Claude API has run with only the developer's client-side shell tool, and the team now adds web fetch or web search. After that change, code can run in two places, even though nobody listed a sandbox tool. The system prompt should then say that files, variables and state are not shared, and which tool reaches the user's local system. The extra environment is the code execution sandbox, which both web tools enable automatically.